A finance controller is asked whether passing vendor defects from quality to purchasing has become faster. All he has is one total, from defect at the customer to price request sent, and it swings with every long investigation.

The `supplier-escape-to-alternate-source` skill in the Claude for Manufacturing plugin explains the cause. Without `determination_made_at`, the timestamp written when the supplier-caused flag is raised, the metric's two segments collapse into a single number. The second segment is the dead time that the chain actually eliminates, and it disappears behind an investigation that legitimately takes weeks. Keeping the segments apart makes the improvement legible. In the skill's illustration, cutting the handoff from two weeks to two days shows up even while the investigation still takes a week. One blended figure would hide which half moved, so the controller needs both segments reported.